Not all system prompt text on a Claude API request comes from the application. While Claude is set to reason through a problem before it replies, the API contributes a system prompt that supports this reasoning. The developer does not write that prompt. The feature that triggers the addition is thinking, and the added prompt accompanies requests on which thinking is active.